**Check for an existing link before building anything**

Does this customer already have a workspace linked to their user profile? A yes sends the platform to a dedicated procedure for already-linked workspaces. A no means starting fresh and then redirecting whatever Claude traffic the customer currently has. For a customer who holds their own bucket under Enterprise Frontier Safeguards (EFS) on Claude Platform, that fresh start is a new linked workspace, made in the Claude Console or with the Admin API.